**Worked Example: A Suspiciously Large Jump in a Claude Eval Score**

A developer is hill-climbing a Claude-powered app, which means running a fixed eval, editing the app and re-running. After a small prompt edit, the reported score leaps far beyond anything expected. The working rule is that a too-good-to-be-true number counts as a measurement bug until a manual cross-check says otherwise.

**Cross-check the aggregate.** The developer recomputes the score by hand from the per-case values. With illustrative grades of 0.5, 0.25 and 0.75, the mean is 0.5 and the sum is 1.5. If the baseline was reported as a mean and the new run as a sum, the apparent breakthrough is arithmetic. The developer makes this cross-check a standing step of the process so that catching such an error never depends on luck.

**Check what served the requests.** Next comes a single smoke case, with `model` read from the response and not from the config. If the server silently substituted a model, every comparison is invalid. The scaffold `runner-scaffold.mjs` asserts this by default, along with retries that back off with jitter and are counted. This developer wrote the runner, so both checks are done separately.

**Compare the remaining gain with the noise.** Suppose a modest difference survives. The yardstick is the noise floor, defined as the paired-difference confidence interval half-width at the current n × R (cases times reps) and computed from the baseline at the rep count it really used. That figure should already be on hand, because it belongs among the checks completed before round 1.